**Q: New to this chart. How do I tell cma-sandboxes what kind of cluster I'm on, and is there a sample config to copy?**

Set the `platform` value. In the cma-sandboxes Helm chart from anthropics/anthropic-cli, that one value chooses everything that differs between kinds of cluster. For a GKE cluster, your values file would include:

```yaml
platform: gke
```

The logic that acts on `platform` is in `templates/_helpers.tpl`, so read that template if you want to see what changes per cluster type. The test in `chart_test.go`, one directory above the chart, renders each platform.

For a starting point, open the chart's `examples/` directory. It holds one worked values file per platform, which you can adapt and pass to Helm with `-f`.